Revoking an unused CA is one of the setup repairs for MCP tunnels in Claude Enterprise. CA stands for certificate authority, and this repair applies to a CA from the tunnel's setup that is not in use. The other repair listed beside it is running setup again. Replacing a CA later also involves the tunnel stack's `setup` component, which runs with a setup token and connects to `api.anthropic.com` on TCP 443.